Hive inspections pile up in a beekeeper's notebook, and his daughter is writing a Rust tool that asks Claude what the notes suggest. She has the question as text but doesn't know how to wrap it into a request.

With the Anthropic Rust SDK for the Claude API, `MessageParam::user` turns a string into a user turn, meaning one message from the person asking. The request builder takes its turns as an array, so even a single question goes in square brackets:

```rust
use anthropic::{Client, types::messages::{MessageCreateParams, MessageParam, Model}};

let question = MessageParam::user("The colony has many queen cells. What should I check next?");
let params = MessageCreateParams::builder()
    .model(Model::ClaudeOpus5_6)
    .max_tokens(1000)
    .messages([question])
    .build();
```

`Client` is imported from the crate root, while `MessageCreateParams`, `MessageParam` and `Model` come from `types::messages`. `Model::ClaudeOpus5_6` selects `claude-opus-5-6`. The finished `params` go to `client.messages().create(params).await?`.